**A saved transcript makes a poor reference**

Saving Monday's terminal output and checking Tuesday's against it will probably show differences, even when nothing in the code changed. The release note may be phrased another way, and the deploy outcome may land in a different position. Neither is a sign of a bug: wording and order vary from run to run. This applies to the agent's messages in the Python async tools tutorial program for Claude Managed Agents (beta), the one that deploys in the background while requesting a draft.